**Who can read what Claude writes back**

A group handling confidential detail needs to know where Claude's answer will be seen before asking the question. If the request is made in a private channel, the audience for the answer is the channel's members and nobody else. Claude Tag limits the visibility of its private-channel replies this way. One check after running a sensitive task is to confirm that the reply is visible only in that channel and uses only what the channel holds.